**What breakdown-to-next-report produces**

The breakdown-to-next-report skill in the Claude for Manufacturing plugin outputs the ranked candidate causes of a breakdown, each with its evidence and a discriminating test that tells it apart from the others. It adds the cited history behind each cause and a plain statement of what the sensor data showed. A PM (preventive maintenance) plan adjustment is drafted for the planner, and a structured downtime record flows into the next report. Two more items complete the output: a required figures block and the maintenance section of the Operations command-center page.